Company fit is one of four scoring dimensions in the lead-triage skill of Anthropic's small-business plugin. It compares a lead's industry and employee count with the owner's ideal customer profile, abbreviated ICP. The default ICP is any industry and 1–50 employees. The skill tells Claude to read both values from the company associated with the lead in HubSpot, not from the contact record.